List Files (`GET /v1/files`), in the Claude API's beta Files API, accepts three optional request headers. `anthropic-version` is a string, `anthropic-beta` is an array of `AnthropicBeta` values, and `anthropic-workspace-id` is a string. The following call sets the first of them, `anthropic-version`, to `2026-10-21` alongside the `Authorization` header that carries the API key:

```bash
curl https://api.anthropic.com/v1/files \
    -H 'anthropic-version: 2026-10-21' \
    -H "Authorization: Bearer $ANTHROPIC_API_KEY"
```